**Q: I came across something called iubenda in the Claude marketplace. What is it, and what would I use it for?**

It's a plugin whose full name is "iubenda: Privacy policy & cookie banner". The Claude marketplace lists it for GDPR and CCPA compliance, meaning the General Data Protection Regulation and the California Consumer Privacy Act. Its headline names three areas: cookie consent, a cookie scanner, and terms and conditions.

The idea is that you handle your website's privacy compliance by asking Claude. You add the plugin to Claude and make your requests in conversation, whether that means generating a policy, scanning a live site for trackers, or setting up a banner that collects cookie consent from visitors.